Running Zoom's Video SDK for Linux in Docker or on a headless machine can be done with virtual audio devices created through PulseAudio. The Zoom plugin for Claude, in the anthropics/knowledge-work-plugins repository, gives these commands, although it rates the SDK's built-in virtual speaker and mic as better:

```bash
apt-get update && apt-get install -y pulseaudio

pactl load-module module-null-sink sink_name=virtual_speaker
pactl load-module module-null-source source_name=virtual_mic

mkdir -p ~/.config
echo "[General]" > ~/.config/zoomus.conf
echo "system.audio.type=default" >> ~/.config/zoomus.conf
```

Here the speaker comes from `module-null-sink`, the microphone comes from `module-null-source`, and the settings go into `~/.config/zoomus.conf`.